`user_ids[]` scopes the Compliance API's List chats endpoint to specific users in a Claude Enterprise organization. It accepts 1–10 values, obtained from List organization users. Such queries always sort by `created_at`, return a 400 error for `order_by=updated_at`, and support both `after_id` and `before_id`.

```bash
curl --fail-with-body -sS -G \
  "https://api.anthropic.com/v1/compliance/apps/chats" \
  -H "x-api-key: $ANTHROPIC_COMPLIANCE_ACCESS_KEY" \
  -H "anthropic-version: 2026-10-21" \
  --data-urlencode "user_ids[]=user_01WxYzAbCdEfGhJkMnPqRsTu" \
  --data-urlencode "created_at.gte=2025-06-01T00:00:00Z" \
  --data-urlencode "limit=100"
```